ETFs, mutual funds, individual bonds, SMAs, model portfolios, and alternatives are the investment types across which a financial advisor can explore portfolio changes in Claude using one marketplace connector. Its listing on claude.com also says advisors can use it to review a portfolio, learn what drives risk, and weigh concentration and cost. That connector is BlackRock Advisor Center.